Aerial photographers using a drone flight planner want to ask whether conditions are flyable at a shoot location. The developer has a working data feed and wonders what to write so that Claude, through the Claude API, understands the function.

Two parts of the tool definition deserve attention. The name should be specific, so `get_current_weather` is better than `weather`. The description should be detailed, because Claude leans heavily on it to understand when to use the tool and how.

```json
{
  "name": "get_current_weather",
  "description": "Get current weather for a location. Call this when the pilot asks about conditions at a shoot site right now. Pass the city and state.",
  "input_schema": {
    "type": "object",
    "properties": {
      "location": {
        "type": "string",
        "description": "City and state, e.g., San Francisco, CA"
      }
    },
    "required": ["location"]
  }
}
```

Here the name says what the tool fetches, while the description supplies the trigger and the input to send.